**Getting a prompt before Claude Code searches a folder**

To be asked before Claude runs Grep or Glob on a folder such as `docs`, add an ask rule, which makes Claude Code require approval. The rule has to be named `Read`, as in `Read(docs/**)`, since a path rule under `Grep` or `Glob` doesn't match searches. The prompt has a gap: it appears when the search tool is called on a path that matches the pattern, and it doesn't appear when Claude searches a working directory higher up and files from `docs` turn up in the results.